# Timeline of a send-mode run

This is the order of events when `/ip-legal:cease-desist --send` runs on a configured practice profile. The command comes from the cease-desist skill in the IP Counsel (`ip-legal`) plugin, published in Anthropic's GitHub repository anthropics/claude-for-legal, and it drafts a cease-and-desist (C&D) letter.

1. **Context check.** Claude is told to look at the `## Matter workspaces` setting. An `Enabled` value of `✗` means it skips ahead with practice-level context. With workspaces on and no active matter, it asks: "Which matter is this for? Run `/ip-legal:matter-workspace switch <slug>` or say `practice-level`."
2. **Four identifications.** The skill covers the right, the conduct, the relationship and the demand, in that order.
3. **Calibration.** The letter is fitted to the enforcement posture recorded in the practice profile.
4. **Drafting.** Citations marked `[CITE:___]` count as unverified until a citator run has checked them. The source attribution tags remain on the draft.
5. **The pre-delivery gate.** The skill's name for this step is the "loud gate". In it, Claude is to surface two things from the practice profile: the approver listed on the C&D row of `## Enforcement posture → Approval matrix`, and any automatic escalations. The skill's wording is "Surface both in the gate; do not smother them."
6. **Final draft.** No final draft is written to disk until the gate has run, and the skill forbids skipping the gate.